**"Prompt is too long" recovery in Claude Code 2.1.281**

"Prompt is too long" is an error that Claude Code recovers from with a summary of the session. Version 2.1.281 (September 23, 2026) improved this recovery for one type of session: those dominated by a single very large first prompt. Previously that prompt was left out of the summary. After the change, Claude Code summarized the large first prompt on its own, so it was no longer omitted.